**Q: Should my runner append a row to `trajectory/scores.tsv` after each round? That's how I tracked scores on my last project.**

No. In an eval hill-climbing project for a Claude app, `trajectory/scores.tsv` is derived output, and the eval runner never writes it. The runner's job ends with the files in the round's folder `vN/`: per-case rows in `results.jsonl`, the aggregate in `summary.json` and the transcripts under `traces/`. The report builder then regenerates `trajectory/scores.tsv` from those files. Both versions of the builder do this, the full one and the lite one, so the division of labor is the same whichever report you use. To bring the file up to date, run the report builder.